**Swapping buckets without diverting Sealed Safety Data**

If you want new Sealed Safety Data to keep going to storage that you own while you replace an Amazon S3 bucket, swap the selection directly from the old bucket to the new one. Detaching first and attaching afterward is the sequence to avoid in the Enterprise Frontier Safeguards (EFS) beta. With the old bucket taken off the workspace ahead of the switch, newly sent data can be routed to Anthropic-managed storage.